A software tester has recorded her screen while reproducing a crash in a checkout form. The recording shows the problem better than she can describe it in writing, and she wants to know whether Claude can look at the clip with her.

LetMeWatch, a plugin listed in the Claude marketplace, is aimed at this kind of need. Its listing says it gives Claude "eyes for video." The method is to extract key frames, which are selected still images from the video, using scene detection. Claude then analyzes the content. According to the listing, the plugin covers screen recordings, bug reports, tutorials and any video content, so a recorded bug report like the tester's is one of the named uses. The marketplace page at claude.com/marketplace/plugins/letmewatch has an "Add to Claude" link for the plugin.